# Architecture critique: a Claude agent for triaging bug reports

The proposal describes a Claude API agent that reads bug reports, queries trackers and suggests owners. Five points need revision.

**1. The custom MCP client is only partly needed.** The hosted tracker is a remote Model Context Protocol (MCP) server. The MCP connector lets Claude call its tools with no MCP client of ours. A client remains justified for the local server on developer machines and for MCP prompts and resources. There, use the SDK's client-side MCP helpers to convert between MCP types and Claude API types.

**2. Drop the firewall change.** The build-log MCP server is inside our private network. MCP tunnels reach it over an outbound-only connection, with no inbound port opened.

**3. Lookups are serialized.** Parallel tool use allows several tool calls in one response. For the duplicate search, which loops over our own tool many times, consider programmatic tool calling, where Claude calls our tools from code in the code execution container and skips a model round trip for each call.

**4. The largest model is proposed for everything.** The advisor tool offers another arrangement: a faster executor model does the work and asks a more capable advisor model, mid-generation, for a plan or a course correction.

**5. Phase changes rewrite the cached prefix.** Use mid-conversation tool changes to offer or withdraw tools while the tools array stays fixed, mid-conversation system messages to add instructions while the top-level system prompt stays fixed, and a per-message `output_config` to alter effort for later turns. All three preserve the prompt cache.